The `tool_choice` values `any` and a named tool both force a tool call, and on Claude Haiku 5.5 a forced call skips thinking: the Messages API response begins with the call itself. The `auto` value leaves room for thinking first:

```json
"tool_choice": { "type": "auto" }
```

With `auto`, the prompt should say when the tool is to be used. Whatever `thinking` blocks Claude Haiku 5.5 returns are sent back unmodified together with the tool results.